Zara ports a fleet-dispatch agent on Claude Opus 4.5 to Amazon Bedrock (`bedrock-runtime`) and needs to know where the switch for reasoning between tool calls goes. With extended thinking (thinking type `"enabled"`, deprecated), that switch is the `interleaved-thinking-2025-05-14` beta. On `bedrock-runtime` it belongs in the `anthropic_beta` array of the request body:

```json
"anthropic_beta": ["interleaved-thinking-2025-05-14"]
```

Her other deployments sometimes route to Claude Opus 4.6, where the beta does nothing. That's harmless on the Claude API, Amazon Bedrock (`bedrock-mantle`), Claude Platform on AWS, Claude Models on Google Cloud (Anthropic managed), and Claude Models on Google Cloud (Google managed). Those five accept the beta on any model and ignore it where it has no effect, so Zara needn't strip it per model there.